**Handoff note: our Compose stack for self-hosted Claude Managed Agents, still on 0.15.0**

You're taking over a Docker Compose deployment with a PgBouncer that we run ourselves in transaction mode, plus one Compose file and a few mounts of our own. Two jobs remain before the upgrade to 0.20.0.

**Job 1: session mode, on the running stack.** After allowing 29 connections per server in the database and pool, edit `pgbouncer.ini` at a quiet time, and change any override for our database or user as well:

```ini
pool_mode = session
```

The servers then have to reconnect. Stop PgBouncer with its `SHUTDOWN` command and start it again. If you reload it instead, restart the servers right away from the running stack's directory:

```bash
docker compose restart cma-onprem
```

The service has that name on 0.15.0 or earlier, and later releases use `docker compose restart cma-server`. A provider-managed PgBouncer would call for the same server restart. Without a restart, some API requests fail, and sessions can stop answering for several minutes.

**Job 2: paths, in the new release's files only.** The new Compose files live one level down, in `compose`. Go through the new `.env`, `compose.config.yaml` and Compose files, or the server won't locate our files. In our own Compose file, relative paths gain a level (`./bin` turns into `../bin`) and the service `cma-onprem` becomes `cma-server`. Container paths move from `/etc/cma-onprem/` to `/etc/cma-server/` and from `/run/cma-onprem/` to `/run/cma-server/`.

For those last two, edit what follows the first colon of each `volumes:` line. The part before it is the host path, and renaming it leaves Docker mounting an empty directory.